**Q: I'm fixing a bug in anthropic-sdk-typescript for the first time. What do reviewers expect around tests and duplicated code?**

The repository's REVIEW.md lists three findings in this area that are reported as Important. The first is a fix made to only one copy of logic that exists more than once, so look for the other copies. The second is a behavior change with no test that fails before the change and passes after it.

The third concerns a hand-written list of fields, variants or names that generated code also carries. If missing a member of that list would cause a bug, and there is no tripwire test guarding it, the reviewer reports it.